# Worked example: reading a Create RBAC Group response

An administrator in a Claude Enterprise organization, the only kind that can use the RBAC Groups API, posts the name "Engineering" to the Claude API endpoint `POST /v1/organizations/rbac_groups`. The call creates a role-based access control group and returns status 200 with this `RBACGroup` object:

```json
{
  "id": "rbac_group_012rppKaSVsmTo6NqRDXQXNF",
  "created_at": "2024-10-30T23:58:27.427722Z",
  "name": "Engineering",
  "role_ids": [
    "rbac_role_016J8xVtKpDq3Wy9ZmN2hR4s"
  ],
  "source_type": "direct",
  "type": "rbac_group",
  "updated_at": "2024-10-30T23:58:27.427722Z"
}
```

All seven fields of the object are present: `id`, `created_at`, `name`, `role_ids`, `source_type`, `type` and `updated_at`. The `type` is `"rbac_group"`, as it always is for this object. The group ID is `rbac_group_012rppKaSVsmTo6NqRDXQXNF`, and the one role ID listed is `rbac_role_016J8xVtKpDq3Wy9ZmN2hR4s`.

The `source_type` reads `"direct"` because every group created via the API receives that value. The two timestamps follow RFC 3339. `created_at` marks the creation of the group and `updated_at` marks its last update, and in this response they are identical.

A parser has to allow for `role_ids` being `null` instead of an array of strings. That value says role data was temporarily unavailable, and a retry is needed to tell it from a list that is truly empty.

A failed call returns an error instead of this object. One possibility is HTTP status 403 with `sandbox_egress_restricted` as the value of `error.details.error_code` in the body. The general HTTP errors of the Claude API are also possible.